The aim is for work that needs a person to get "the version of you that hasn't already spent four hours hunting for context." Anthropic describes getting there by having the gathering finished before the user starts, so it stops being a task the user performs. That happens once the tool is reading the user's folders and is connected to their apps. The tool in question is Claude Cowork, and the claim appears in Anthropic's Claude Cowork product guide.